**One JWT per audience when the rule's audience is blank**

A federation rule with a blank audience expects `https://api.anthropic.com`, which usually isn't the audience that your OAuth app's client authentication expects. A Linked billing back end (beta, Claude API) in that position asks its identity provider for two JWTs, one for each audience. Store the JWT for `auth.claude.com`, the client assertion, in the file that `CLIENT_ASSERTION_FILE` points to. Store the federation JWT where the SDK and CLI look for it: the file named by `ANTHROPIC_IDENTITY_TOKEN_FILE`.